Answers from an elevator technician's troubleshooting app got vaguer after a redesign. The old version sent Claude the service bulletins for the unit being repaired. The new one sends the bulletins for every unit the company maintains, and the request still fits within the model's limit.

Fitting is not the same as helping. A larger context window (the text Claude can reference when generating a response) allows longer and more complex prompts, but more context isn't automatically better. As the token count grows, accuracy and recall degrade, a phenomenon known as context rot.

Curating what goes into the context is just as important as how much space is available. The developer should go back to selecting the bulletins relevant to the unit and fault at hand. Anthropic's article "Effective context engineering" explains why long contexts degrade and how to engineer around it.